**Q: Does the Greenhouse connector for Claude handle offers and sign-offs?**

It handles both, according to its listing in the Claude marketplace. Under the heading "Offers and approvals," the listing says the official Greenhouse MCP server lets Claude create and update offers, run approval flows, and manage approver groups. One of the tools it names in this area is `create_approval_flow`. The server is the link between Claude and a Greenhouse recruiting workspace, and these offer and approval functions are part of a set of more than 150 tools that you use through plain-language requests.